**How do I pull per-person Claude usage for my company through the API, and what kind of key do I need?**

Call the List User Activity endpoint of the Claude API, `GET /v1/organizations/analytics/users`. It returns activity metrics for each user in your organization. Two conditions apply: the organization has to be on a Claude Enterprise plan, and the API key you send must carry the `read:analytics` scope.

A minimal request looks like this:

```bash
curl https://api.anthropic.com/v1/organizations/analytics/users \
    -H 'anthropic-version: 2026-10-21' \
    -H "Authorization: Bearer $ANTHROPIC_API_KEY"
```

In this call the key travels as a bearer token in the `Authorization` header, read from the `ANTHROPIC_API_KEY` environment variable, and the `anthropic-version` header is set to `2026-10-21`.